Fatima, a student, has just run `/voice` in the Claude Code CLI. She presses `Space`, starts talking instantly, and notices a couple of blank characters appear before anything is recorded.

She is in hold mode, the default for voice dictation, which works as push-to-talk: recording runs while `Space` is held, and releasing it stops recording and finalizes the text. Claude Code detects a held key by watching for rapid key-repeat events from the terminal, so a brief warmup comes first. The footer shows `keep holding…` during warmup and `listening…` once recording is active, which is her cue to speak.

The characters typed during warmup are removed automatically when recording activates. A single tap of `Space` still types a space, because only rapid repeat triggers hold detection. Dictation requires a Claude.ai account and a local microphone.